**Giving one project the full story**

A person may want to present their most important piece of work with the whole design process behind it: what the problem was, what research came first, how the design went through iterations, which obstacles arose and were solved, and what impact was measured. Wireframes, feedback from users and lessons learned can be added too. After Claude has built the portfolio, a follow-up prompt naming the project and these topics asks Claude to expand it into a full case study page.